**I keep an inventory of secrets to rotate. What goes on it for Anthropic API keys under Claude Models on Google Cloud (Anthropic managed)?**

Nothing, because this platform has no API keys. The Claude Console can't create keys for the organization that belongs to it, so there is none to store or rotate. Calls are authenticated with a Google access token, which the SDK clients (in beta) obtain from Application Default Credentials.

Three familiar variables are ignored by those clients: `ANTHROPIC_API_KEY`, `ANTHROPIC_AUTH_TOKEN` and `ANTHROPIC_BASE_URL`. The `ant` CLI treats the first two differently. There `ANTHROPIC_API_KEY` and `ANTHROPIC_AUTH_TOKEN` outrank the Google Cloud settings, so unset them before using `ant` with this platform.